**"Files over the limit" says Block, but an oversized upload still reached Claude. Is that a bug in Inference hooks?**

Not necessarily. In Inference hooks for Claude Enterprise, file checks (beta) compare each covered file with **Largest file size (MB)**, and **Block (default)** refuses one that is larger. The refusal has exceptions: shadow mode, where nothing is blocked; files outside the rollout percentage set in **Requests inspected (%)**; and cases that a file check doesn't cover.

Also confirm that nobody switched the setting, since it saves as soon as an option is picked. The alternative, **Allow with no check**, passes an oversized file without sending a file frame to your AI security server. Under that option, a member can avoid inspection simply by making a file larger than the limit.